**MCP Registry aggregators**

An aggregator, in the context of the Model Context Protocol (MCP) Registry, is a downstream consumer of the registry that provides additional value on top of it. One example is a server marketplace that gives MCP servers user ratings and runs security scanning on them. Anyone building an aggregator should account for the registry's stage of release: the MCP Registry is currently in preview, and breaking changes or data resets may occur before it reaches general availability.